**Q: Could one root do double duty, signing for our Claude Enterprise MCP tunnel and for a few internal dashboards? And is there anything to know about the file itself?**

Sharing the root doesn't meet the requirements. The certificate authority (CA) that you provide must be dedicated to the tunnel, so the dashboards need a different CA. The tunnel's CA must also be a private, self-signed root, which excludes intermediates and publicly trusted roots.

As for the file, it contains exactly one certificate, in PEM encoding, and its size is at most 8 kB. A bundle with several certificates doesn't fit that description, and neither does a single certificate that exceeds the size limit or uses another encoding.